Three regions mean three queries when measuring an application's Claude usage or cost on AWS. Each response contains data for the workspaces of just one region, so the full figure is the sum of all the responses, and a skipped region leaves the total short. This per-region scope is how the Usage and Cost Analytics API behaves on Claude Platform on AWS.